Blackthorn Forge MCP, the MCP server that lets Claude operate Blackthorn Events in Salesforce, includes one tool group for forms and another for email and audiences. The form tools build registration forms, add questions and create managed dropdowns. The email and audience tools browse templates, list segments/audiences, schedule campaigns and pull performance metrics.